A document Q&A agent and a batch auditor can both be asked for high accuracy, yet Claude Managed Agents (beta) treats them differently. The auditor's dynamic workflow run handles many items, so a second agent may review each of them. The Q&A agent replies to one question at a time, and each extra pass would multiply the cost of every answer. It gets the documents and tools it needs, a system prompt telling it to check its own work, and higher effort, with a checker added only on the user's explicit request. Second-look review applies to a run's items alone.